**Pairing session: a Go service that resumes cached turns**

Two engineers are adding Resumable Messages (beta, header `resumption-2026-10-08`) to a Go SDK service on Claude Models on Google Cloud (Google managed). The service already uses prompt caching. With the new feature, a turn that stops early can return a resumption token, and the next request sends it to carry on.

**Priya:** My plan is to start with a small `MaxTokens` and double it on each resuming request. `max_tokens` is one of the fields that a resuming request is allowed to change.

**Tomás:** In general, yes. We're on the Google managed offering with prompt caching and the Go SDK, though, and that combination calls for the same `MaxTokens` from the first request of the turn to the last.

**Priya:** I thought the caching rule here concerned field order.

**Tomás:** That's the base rule. Each request body puts `messages` ahead of `resumption` and ahead of any other top-level field that changes while the turn runs. The Python, Go, Java and PHP SDKs follow the alternative instead, which is a fixed limit. It's spelled `max_tokens` in Python, `.maxTokens()` in Java and `maxTokens` in PHP.

**Priya:** Our small script that writes the JSON by hand would follow the ordering rule, then.

**Tomás:** Right, since it uses none of those four SDKs. If it raises `max_tokens` mid-turn, that field belongs after `messages`.

**Priya:** I also sketched a version built on message threads, since `thread` is listed as changeable.

**Tomás:** Drop that one. The Google managed offering has no message threads, whether or not Resumable Messages are enabled.

They choose one `MaxTokens` value per turn and reuse it on every resuming request.